**I already have plenty of spreadsheets. What I usually lack is the story behind the numbers, like why a market is growing. Is the Euromonitor Passport connector in Claude any use for that, or does it just return statistics?**

It handles that kind of question too. Besides quantitative questions, the Euromonitor Passport connector for Claude accepts qualitative ones. Users can explore expert analysis, emerging trends, growth drivers, and competitive context, all drawn from Passport's narrative research. A question about why a market is growing falls under growth drivers. The Claude marketplace listing presents this as a separate capability from retrieving statistics and historical series. An active Euromonitor Passport subscription covering the industries and geographies in question is needed.